Dmitri wrote a script that parses member spend as whole numbers, and it crashed on the value `"12050.5"`. He also noticed a busy teammate briefly showing zero spend.

Both results match how `items.period_to_date_spend` works in `anthropic_effective_spend_limits`, a data source of the public-beta Anthropic Terraform provider. The field is the member's spend so far in the current period, given as a non-negative decimal string in the minor unit of `currency` (cents for USD). Metered usage is not rounded to whole cents, so the value may carry fractional minor units up to three decimal places. Dmitri's parser needs to accept decimals.

The zero has its own explanation. The field reads `"0"` when the spend reading is temporarily unavailable, so a `"0"` alone does not prove that the member spent nothing.